Update Compliance Settings is a Claude API endpoint, called as `POST /v1/organizations/compliance_settings`, that changes an organization's Compliance Settings. It is listed in the beta part of the Claude API reference. The request body carries a `state` parameter, either `enabled` or `disabled`, which determines whether the Compliance API is on for the organization. The call returns a `BetaComplianceSettings` object.